Elena builds the OAuth service for her company's internal tools. When Claude's requests began failing with `injection failed` and HTTP 502, she added a long explanation to her server's error responses, hoping that it would show up in the Slack thread. It never did.

Her server is connected as an authorization server through Claude Tag's federated agent access. The failure appears in its log as a `POST` to the token endpoint answered with a 4xx, typically:

```json
{"error":"invalid_grant"}
```

This means that the server didn't accept Claude's identity token as a JWT bearer assertion. Claude doesn't read `error_description`, which is why Elena's text went unseen. She should write the detail to her server's log and diagnose the rejection from there.